Reactive environment management, with direnv as the changelog's example, gained hook support in version 2.1.83 of Claude Code, the coding tool from Anthropic that runs in the terminal. That release supplied two new events for hooks to respond to. One is named `CwdChanged` and the other is named `FileChanged`.